Ingrid looks after observability for a manufacturing company on Claude Enterprise. Her team already runs an OpenTelemetry collector, and she would like what colleagues do in Cowork to arrive there with the rest of the company's telemetry. For now, an Owner sends her a monthly screenshot of plugin usage counts.

Monitoring is the feature for this. It lets a Claude organization export members' Cowork activity to the organization's own OpenTelemetry collector. It is controlled separately from plugin availability, the setting with which Owners of Team and Enterprise organizations decide which plugins members can use in claude.ai and Cowork, so Ingrid should ask for monitoring to be set up as its own task. The counts in the screenshot come from the **Inventory** tab or **Plugins** page in **Organization settings**, where **Users (30d)** shows the distinct people who used each plugin or skill in the last 30 days.